`next_page` is one of two top-level fields in the object returned by the Claude API's beta List User Activity endpoint, `GET /v1/organizations/analytics/users`. The other is `data`, an array of user activity rows. `next_page` holds an opaque cursor string for the following page, or null when no results remain. The endpoint is open to Claude Enterprise organizations with a `read:analytics` API key. The shape, with rows left out, is:

```json
{
  "data": [],
  "next_page": "next_page"
}
```